**Q: How do I clear the "allowed hosts include its own token endpoint" 403 in Claude Tag? Our hosts are set to `*.example.com` and the token endpoint is on `auth.example.com`.**

Open the **Edit connection** dialog for the authorization server connection and narrow **Allowed hosts** to only the APIs Claude calls with the returned access token, for example `api.example.com`. Leave no wildcard that covers the token endpoint's host, so `*.example.com` has to go. If the API and the token endpoint share one host, you have two options: use a different host for one of them, or remove the authorization server and connect it again with **Allowed API paths** listed. Changing federated connections in Claude Tag needs an organization Owner or an admin with full Claude Tag management permission.